**The "Comprehensive code review workflow" example command**

The "Comprehensive code review workflow" command is the multi-component example in the plugin-dev plugin's command-development reference (`plugin-features-reference.md`, anthropics/claude-plugins-official). It reads the file named by the first argument through `@$1`, runs four parts and merges them into one final report. `${CLAUDE_PLUGIN_ROOT}` resolves to the plugin directory's absolute path.

```markdown
---
description: Comprehensive code review workflow
argument-hint: [file-path]
---

File to review: @$1

Execute comprehensive review:

1. **Static Analysis** (via plugin scripts)
   !`node ${CLAUDE_PLUGIN_ROOT}/scripts/lint.js $1`

2. **Deep Review** (via plugin agent)
   Launch the code-reviewer agent for detailed analysis.

3. **Best Practices** (via plugin skill)
   Use the code-standards skill to ensure compliance.

4. **Documentation** (via plugin template)
   Template: @${CLAUDE_PLUGIN_ROOT}/templates/review-report.md

Generate final report combining all outputs.
```